# Shared Behavior and Rust Shape in the Anthropic SDK for Rust: A Comparison

The CLAUDE.md in Anthropic's anthropic-sdk-rust repository divides design choices between what is matched to the other SDKs and what is taken from the language.

| Matched to the other SDKs | Taken from the language |
|---|---|
| Helper and option names | Structure |
| Defaults and wire values | Naming style |
| Retry rules | API shape |
| Credential precedence and environment variables | |

A divergence from the other SDKs goes in the PR description, not in a code comment.

**Construction in Rust.** A type needing two or more values is made with `builder()`, each value set by name, and has no `new()`; nor does a type whose only value is a boolean, a date or nullable. For a tagged union that callers send, variants with at most four values and no two of one type have functions such as `ContentBlockParam::text("Hi")`. Exceptions come from `x-stainless-rust-positional-constructor` in the spec. Where `new()` exists, it accepts the required values as `impl Into<…>` in spec order, and optional ones are chained setters that usually accept an `Option` too. Numbers and booleans that are sent use exact types, since `true` converts into a number.

**Reading replies.** The shared rule says not to reject a response the SDK could hand to the user. For its generated types, the Rust SDK replaces that rule: it checks a reply on reading, because a plain field cannot say that nothing came. Helpers add no further checks, and long-running helpers read leniently. A field that the spec makes required on a released type is placed in `kept_optional`.